Before any Slack announcement text gets written, five things need to be settled: the destination channel, the intended audience, the key message or call to action, any deadline or date worth highlighting, and a tone that is formal, casual or urgent. Where the user's context makes one of these clear, the question is left out; the rest are put to the user. This is the first step that the Slack plugin's `draft-announcement` command, in the anthropics/knowledge-work-plugins repository, lays out for Claude.